The `computer-use-2025-01-24` beta header enables computer use, meaning desktop control through screenshots, mouse, and keyboard, on Claude Haiku 4.5. It goes with the `computer_20250124` tool version and must be sent on every request. In the SDKs, use the beta namespace and pass the value through `betas`; the C# and Go SDKs call it `Betas`, the Java SDK uses `.addBeta()`, and the Rust SDK uses `.add_beta()`. Only the computer use tool needs the header, so bash and text editor tools in that request do not.